Deploying Claude API calls at the edge is possible from TypeScript or JavaScript on two named platforms, Vercel Edge Runtime and Cloudflare Workers. A project on Nitro qualifies too, as long as it runs v2.6 or greater. The library that covers these targets is the Anthropic TypeScript SDK. If the runtime you want is missing from its supported list, the way to signal interest is an issue on the GitHub repository at github.com/anthropics/anthropic-sdk-typescript, either a new one or an upvote.